**Q: Funny thing: our gateway lists a model as `my-gateway-claude-sonnet-4-6`, yet Claude Code's `/model` menu calls it `Sonnet 4.6`. Where did that label come from, and can I choose my own?**

Claude Code recognized the ID and used the model's name. For entries found through gateway model discovery (the startup query to `/v1/models`), the picker chooses a label in this order. First comes `display_name`, provided the gateway sends one that differs from the `id`. Failing that, the row shows the model's name when Claude Code recognizes the `id`, which is your case, since your entry has no `display_name`. An unrecognized `id` appears as is. To control the label, return a `display_name` that isn't identical to the `id`.